**Forwarding the `system` array from Claude Code**

The `system` array in a Claude Code request should leave a gateway exactly as it arrived, with the attribution block still first. That block, which Claude Code prepends, carries the client name, version and a conversation fingerprint, and `api.anthropic.com` strips it when it arrives unchanged in first position. If the gateway adds a system block ahead of it, or moves an existing one ahead of it, the model sees the attribution block and the block becomes part of the prompt cache key.